**The four tests of an `ant apply` walk**

`ant apply`, in Anthropic CLI 2.18.0 or later, selects Claude Managed Agents resources from a directory argument when any one of these holds:

- The file has a top-level `type:`.
- The file lies directly in `agents/`, `environments/`, `memory_stores/`, `vaults/` or `deployments/`.
- The filename is, or starts with, `agent`, `environment`, `memory_store` or `deployment`.
- The item is a directory containing a `SKILL.md`, which is how a skill is stored.

The walk descends to any depth, so a match far below the starting folder still counts.